# Architecture decision record: cloud sandboxes for the documentation agent

**Status:** accepted. **Product:** Claude Managed Agents (beta).

## Context

Our agent reads a known set of reference sites with the `web_search` and `web_fetch` tools and writes summaries. It needs an environment, the sandbox configuration that its sessions run in. Two kinds are available: cloud environments, chosen with `"type": "cloud"` in `config` and tuned through `packages` and `networking`, and self-hosted sandboxes, which run on our own infrastructure.

## Points compared

*Operations.* We prefer not to run sandbox infrastructure, which favors cloud.

*Web tools.* A cloud environment with `limited` networking applies its `allowed_hosts` list to both tools. A self-hosted environment places no limit on them, and neither does `unrestricted` networking. The tool's entry in the agent toolset accepts `allowed_domains` or `blocked_domains` for further restriction.

*Retention.* Managed Agents is outside zero data retention (ZDR), with self-hosted Managed Agents under Legacy ZDR as the sole exception. Sessions are stateful resources, so a transcript stays until it is deleted.

## Decision

We use a cloud environment in `limited` mode:

```python
config = {
    "type": "cloud",
    "networking": {"type": "limited", "allowed_hosts": ["docs.example.com"]},
}
```

`limited` fits because we can name every site ahead of time. The case for `unrestricted` arises only when an agent must reach sites that cannot be listed in advance, and that mode carries risks to review first.

## Consequences

- The host list stays explicit and grants the least access the agent needs.
- Someone audits the list on a regular schedule.
- Deleting transcripts is a task that falls to us.